Anthropic may refuse something for an organization while you set up Claude Code's self-hosted Agent Proxy, and two errors can signal it. Your Anthropic account team is the contact, regarding the key's organization, when a 403 reports that something is "not enabled for this organization". The `API:` line printed by this command is what to read in the other case:

```
claude self-hosted-agent-proxy doctor
```

That second case is a session showing `Proxy refused to open a tunnel: 403`, for which a refusal of the proxy for your organization is one possible cause.